Audience intelligence from Dun & Bradstreet and Eyeota, a Dun & Bradstreet Company, can be put to work in Claude with natural language. Dun & Bradstreet says users can find relevant audiences of both the business and consumer kind, look into targeting opportunities, and speed up the planning of a campaign. The Claude marketplace plugin that offers this is called D&B Digital Audiences.